# Request review: Google calls under Claude Tag's credential-minting block

A team lists the requests that Claude will send from a Slack channel through a Claude Tag federated Google Cloud identity. **Block requests that mint new credentials** is on, so Agent Proxy refuses certain requests before they reach Google. The rules below are current behavior and may change.

```
1. POST https://oauth2.googleapis.com/token
2. POST https://storage.googleapis.com/batch/...
3. POST https://storage.googleapis.com/upload?delete
4. POST https://storage.us-central1.rep.googleapis.com/BUCKET_NAME?delete
```

**Request 1: refused.** This is Google's OAuth 2.0 token endpoint.

**Request 2: refused.** A path beginning with `/batch` is an HTTP batch request. Send each call separately.

**Request 3: refused.** It aims to delete several objects from a bucket named `upload`, but a `POST` whose whole path is `/`, `/upload`, `/download`, or `/resumable` is refused on any Google API host other than `BUCKET_NAME.storage.googleapis.com`. For a bucket named `upload`, `download`, or `resumable`, use the bucket's own host:

```
POST https://upload.storage.googleapis.com/?delete
```

**Request 4: correct form.** On a regional endpoint the bucket name belongs in the path. The connection's **Allowed hosts** must cover whichever host the delete uses.

**Encoding.** Form bodies, such as `application/x-www-form-urlencoded` or `multipart/form-data`, are refused, as is anything framed as gRPC, gRPC-Web, or `$rpc`.

**HMAC keys.** The team also planned to list HMAC keys through the Cloud Storage XML API. Cloud Storage requests with a query parameter whose name contains `action` are refused, and that includes XML API requests for HMAC keys. Use the JSON API to list, update, or delete them. JSON API requests that create HMAC keys, or that use `POST`, `PUT`, or `PATCH` on IAM or ACL settings, are still refused.